**Reco's MCP server and actions by Claude**

Reco's MCP (Model Context Protocol) server is not limited to letting Claude look things up. According to the Reco listing in the Claude marketplace, Claude can also take action through it, and the listing gives two examples: adding comments and updating a role. These actions sit alongside the connector's plain-language queries over live security data in the customer's Reco tenant, such as threat alerts and posture issues.